**Q: I added `anthropic-java` to my Gradle build. Is that all I need for Claude Models on Google Cloud (Anthropic managed)? Colleagues on C# and Go want their install commands too.**

Java takes two dependencies, so you're missing one. In Gradle, declare both:

```kotlin
implementation("com.anthropic:anthropic-java:3.27.0")
implementation("com.anthropic:anthropic-java-google-cloud:3.27.0")
```

Maven uses the same pair: group ID `com.anthropic`, artifact IDs `anthropic-java` and `anthropic-java-google-cloud`, both at version `3.27.0`. Your C# colleagues add one package:

```bash
dotnet add package Anthropic.GoogleCloud
```

Go needs a single command as well:

```bash
go get github.com/anthropics/anthropic-sdk-go/v2/googlecloud
```

These provide the SDK client for Claude Models on Google Cloud (Anthropic managed), which is in beta: `GoogleCloudBackend` in Java, `AnthropicGoogleCloudClient` in C#, and `googlecloud.NewClient()` in Go.